**Q: Quick check before I add the Arfiti plugin to Claude: its connector points at mcp.arfiti.com, correct?**

Yes, that's right. The Arfiti plugin's listing in the Claude marketplace shows one connector, which is itself named Arfiti, and states that it connects to `mcp.arfiti.com`. The connector is the link between Claude and the Arfiti finance system. Several of the plugin's skills are described as working through it: arfiti-erp operates the Arfiti ERP through its MCP (Model Context Protocol) connector, and skills such as arfiti-bill-processing and arfiti-billing do their work through the MCP tools.